**Telling Claude where the work is heading**

A corporate development associate spent an afternoon asking Claude for one figure after another: revenue, then margins, then free cash flow. She never mentioned that all of it was meant to feed a valuation, and she was left to work out the method alone.

When prompting Claude for financial analysis, state the end goal upfront so that Claude can suggest appropriate approaches. Her first message could say that she intends to value Netflix (NFLX) and wants to discuss how to go about it before pulling numbers. For a complex job like this, she can also ask Claude for a plan listing the data, calculations and assumptions, and review it before Claude proceeds.